**Plugin update endpoint: picking the build that members are served**

The plugin update endpoint, `POST /v1/organizations/plugins/{plugin_id}`, sets a plugin's served version (the version members receive) in the Plugins API for Claude Enterprise organizations. Direction does not matter to it. A new version's ID promotes that build, and an earlier version's ID rolls members back. Version IDs carry the `pluginver_` prefix, and the call needs an Enterprise Admin API key; the `write:plugins` scope covers it.

```
POST /v1/organizations/plugins/{plugin_id}

{"served_version_id": "<the new version's ID>"}
```